**Q: Intent-Diff Review in Maieutic: what is it?**

The Intent-Diff Review is the core of Maieutic, the teaching IDE that Paula Vásquez-Henríquez built for the Built with Opus 4.7 hackathon. In Maieutic, students write a spec, a plain-language description of what their program should do, before they code. In the review, Claude compares that spec against the final code and classifies each divergence as one of three things: drift, revision or bug. It then surfaces a neutral, non-accusatory question that prompts the student to explain the issue themselves.